Artifacts are the pieces of work that Claude opens in a window beside the conversation, and Claude creates one when the content meets four criteria. The content is significant and self-contained, typically over 15 lines. It is something you are likely to edit, iterate on, or reuse outside the conversation. It stands on its own without extra context from the chat. It is also material you are likely to refer back to or use later.